**Q: I assumed Lacuna Research only indexes arXiv preprints. Is that right?**

No, arXiv is only one of the places it draws from. The Lacuna Research connector for Claude searches papers and preprints from arXiv, from OpenReview and from major machine learning venues. Its marketplace listing names NeurIPS, ICML, ICLR, CVPR and ACL as examples of those venues and adds "and more," so the five named conferences are not the full set. Together these origins supply the over 2.3 million papers and preprints that the listing reports for Lacuna's knowledge graph of ML and AI research.